`create-pin`, part of the MakeBox for Pinterest plugin for Claude, writes and publishes one Pinterest Pin. The Pin can be an image, a carousel or a video, and it is written from the user's facts and media. `create-pin` shows the Pin to the user for approval. After that step, it either publishes the Pin right away or schedules it through MakeBox for Pinterest.